**Q: First time writing a repo skill. Is it limited to one markdown file, or can I bundle code with it?**

You can bundle code. A repository skill for Claude Managed Agents (beta) is a directory, and scripts and resources can sit in it next to `SKILL.md`. A release skill might look like this:

```
.claude/skills/release-process/SKILL.md
.claude/skills/release-process/scripts/run_checks.sh
```

The `SKILL.md` file follows the same format as a custom skill that you upload to your workspace, so there's only one format to learn, and the same authoring guidance applies to both. When a task matches the skill, the agent reads `SKILL.md`, including the scripts and resources that ship with it. These files load without a review step, so mount only repositories you trust.